While a database lookup is running for Claude, the application learns that the user has switched workspaces and wants to say so with operator authority. The note has to wait for the lookup's answer. First append the `user` turn with the `tool_result` blocks, then append the `role: "system"` entry. Reversing that order leaves the entry between a `tool_use` block and its result, which the Messages API rejects with a 400 error. The restriction covers any content-carrying mid-conversation system message, a feature of select Claude models.